**Seven starting points for the Claude Sonnet 5.6 checklist**

The Claude Sonnet 5.6 checklist for migrating Messages API code comes in a different version for each model you leave. Seven are covered: Claude Sonnet 5.5, Claude Sonnet 5, Claude Sonnet 4.6, Claude Sonnet 4.5, Claude Sonnet 4, Claude Haiku 5.5, and Claude Haiku 4.5. The list for Claude Sonnet 5.5 is the shortest, and each of the other six adds more steps. All seven versions close with the same instruction: run the migrated code in a development environment, and switch production traffic only after that test.